An existing Argo CD Application that already runs a Claude Enterprise MCP tunnel stack is not a starting point for a new install. Reusing it replaces the stack that is running. Create a separate Application for the new install, give it the install's name (the one chosen when the connect token was stored), and set its destination to the namespace that has the same name.